Parallel tool calling is a default behavior of Claude's latest models, which issue independent tool calls together when none of them needs another's result. During research, these models launch several speculative searches at once. When gathering context from a codebase or document set, they read multiple files simultaneously so that the context builds faster. They also run bash commands in parallel, and this can go far enough to bottleneck the performance of the system that executes those commands.